# Troubleshooting: picking the wrong admin API for a Claude organization

These entries cover planning mistakes when managing a Claude Console organization (for building with the Claude API) or a Claude Enterprise organization (for using Claude apps such as claude.ai) from code.

**"I can't find a separate API for managing Claude Enterprise users."**
The Admin API does this job. User management for a Claude Enterprise organization, which covers its members and groups, is carried out through the Admin API.

**"I assumed the Admin API was only for the Claude Console."**
It applies to both kinds of organization, with different objects in each. A Claude Enterprise organization uses it for members and groups. In a Claude Console organization, the Admin API handles members, workspaces, and Developer API keys.

**"My plan for Claude Enterprise includes managing workspaces."**
Check which organization you mean. Workspaces are held by a Claude Console organization. A company with Claude Enterprise normally has a parent organization that holds linked organizations of either kind, so the workspaces in question may sit in a linked Claude Console organization. The Admin API manages them there.

**"I need to manage the keys our developers call Claude with."**
Those are Developer API keys, which call Claude in one workspace or several. They are part of a Claude Console organization and are managed with the Admin API.

**"I chose the Analytics APIs for a token and cost report."**
Switch to the Usage and Cost Analytics API, which is the one for token usage and cost. Keep the Analytics APIs for reports on Claude Code use or on how people use Claude in Claude Enterprise.